# Decision guide: which workspace rules apply to a Claude API federation rule?

A federation rule in the Claude API's workload identity federation mints OAuth access tokens for a target. The JSON returned by Get Federation Rule (`GET /v1/organizations/federation_rules/{federation_rule_id}`) shows how a given rule relates to workspaces. Work through these questions.

**Which fields matter?** Three fields describe workspaces: `workspace_id`, `workspace_ids` and `applies_to_all_workspaces`. They appear in an object whose `type` is `"federation_rule"`, together with `id`, `name`, `description`, `issuer_id`, `issuer_name`, `match`, `target`, `attributes`, `oauth_scope` and `token_lifetime_seconds`.

**Whose membership is in question?** The `target` object names the service account. In this sample target, `type` is `"service_account"`, the ID carries the `svac_` prefix, and a name accompanies it:

```json
"target": {
  "service_account_id": "svac_01SDCCSbTxrXDpWc1phhtcfK",
  "type": "service_account",
  "service_account_name": "service_account_name"
}
```

**Must that account be a member of the token's workspace?**

| How the rule is enabled | Membership enforced? |
|---|---|
| `workspace_ids` | Yes |
| `applies_to_all_workspaces` | Yes |
| Only the legacy `workspace_id` binding | No |

Where membership is enforced, the default workspace needs no extra step, because the service account is implicitly a member of it.

**How many workspaces does a minted token cover?** It covers one, whichever way the rule is enabled. With a rule enabled for more than one workspace, the caller makes the selection when the exchange takes place. A deploy job that uses a rule with `applies_to_all_workspaces` set to `true` therefore chooses one workspace at exchange time, and its service account must be a member of the workspace it chose.